**Q: Where's the schema for MCP state handles? I can't find a handle type to declare my `basket_id` with.**

You can't find one because SEP-2567 (Sessionless MCP via Explicit State Handles, created 2026-03-11) deliberately defines none. A state handle is an identifier that the server mints and the model carries into later tool calls, and on the wire it is an ordinary string. The proposal gives handles no schema and no wire format in the Model Context Protocol. They are a tool-design pattern: have `create_basket()` return `basket_id`, then accept that string as a normal parameter in `add_item(basket_id, ...)`. The protocol change that the SEP makes is the removal of sessions and the `Mcp-Session-Id` header.